Error wording is what a C# tool gets to control when it runs under the Claude API's beta tool runner in the C# SDK. The `tool_result` block that carries output back to Claude is constructed inside the runner and no hook reaches it, which currently rules out pre-append edits like setting `cache_control`. For a failure, though, the tool body can throw an exception whose content Claude receives in a result flagged `is_error: true`. That exception is `BetaToolError`.

```csharp
catch (HttpRequestException ex)
{
    throw new BetaToolError($"Document index unreachable: {ex.Message}");
}
```